Connectors in Claude are links between Claude and the outside tools that hold a person's work. Those tools might contain the spreadsheet with this quarter's numbers, the email thread where a decision was made, or the project tracker with a team's deadlines. With a connector in place, the person can ask Claude about the actual file or thread rather than pasting a copy into the chat. Claude then works with the person's real information instead of starting every conversation from scratch.